Missing cache figures in Office agent traces from Amazon Bedrock or Google Vertex AI do not mean the add-in skipped caching, since it always asks for prompt caching. When Anthropic documented the export, those two providers were not yet returning the cache fields through the client the add-in uses, while Claude Platform offered prompt caching. A field absent from the API response is left off the span, and it will show up in the custom OpenTelemetry collector automatically after provider support lands. The affected attributes, on the per-call `agent.stream` span, are `cache_read_tokens` and `cache_creation_tokens`.